# Letter to a first-time Agent Skill author

Welcome to the team. Before you create your first Skill folder, here is why we care about file names and paths.

Claude begins a session knowing very little about your Skill. The `name` and `description` in the YAML frontmatter of `SKILL.md` are the only parts placed in the system prompt at startup. The body of `SKILL.md` arrives later, when a task makes the Skill relevant, and each further file arrives only when Claude opens it with bash Read tools. This on-demand loading is called progressive disclosure, and it works because your Skill lives on a filesystem that Claude can browse selectively.

Since Claude decides what to open, your layout has to signal what each file holds. Three habits help:

1. **Write paths with forward slashes.** Use `reference/guide.md`, even if you work on Windows. Backslash paths cause errors on Unix systems.
2. **Let names state their content.** `form_validation_rules.md` announces its subject, and `doc2.md` announces nothing.
3. **Group by domain or feature.** `reference/finance.md` beside `reference/sales.md` is easy to choose between. `docs/file1.md` beside `docs/file2.md` is not.

Once the folder looks tidy to you, do not assume that Claude will move through it as you expect. Send real requests, the kind your users will send, and verify that Claude can navigate the directory to the right files. If it fails to follow a reference to an important file, the link may need to be more explicit or prominent. If it never opens a bundled file, that file may be unnecessary or poorly signaled in your main instructions.